**Plugin changes on a Bundle are recorded as events**

Adding a plugin to a Claude Tag Bundle or taking one away is not a silent operation, because the change records an event. A Bundle is what supplies Claude with tools and plugins in the Slack channels and workspaces it's attached to. An admin who needs to know which event corresponds to such a change will find it listed with the Claude Tag Activity Feed events. The Claude Tag API used to make these changes programmatically is in beta and limited to Claude Enterprise organizations.